Getting a five-hour session limit or weekly usage limits back to full is possible for some members of the Claude Team plan, where Standard and Premium seats both come with usage limits. The means of doing it is called a limit reset, and a member must have one in order to use it.